The Dragonboat plugin for Claude has a stated requirement: a Dragonboat account with MCP (Model Context Protocol) enabled. Having an account is not enough unless MCP is turned on for it. The marketplace listing gives the access address in this form, where the first part is a placeholder for the customer's own account:

```
<your-account>.dragonboat.io/mcp
```